The cold-start-interview skill of the employment-legal plugin (anthropics/claude-for-legal on GitHub) has Claude give new users an orientation before setup questions begin. According to it, the plugin "learns how you actually work," which it spells out as the user's practice, risk calibration and house conventions. What it learns is written into a plain-text file that the plugin reads from every time. The orientation also tells the user that everything they answer can be changed later.